Picture a chat front end built on Claude Managed Agents, where the person keeps typing while the session has stopped to wait for the application. If the session has no async tools, forwarding that text as a `user.message` fails with HTTP status 400, because a session waiting on its client admits only settle events. With async tools, the same message avoids that error. The waiting state is easy to recognize, since the session shows it as `stop_reason: requires_action`.